**I'm grepping our repos to find out which Google Cloud offering each service calls. Which client names give it away?**

Each Anthropic SDK names the two clients differently. The base pair is `AnthropicVertex` for Claude Models on Google Cloud (Google managed) and `AnthropicGoogleCloud` for Claude Models on Google Cloud (Anthropic managed), which is what you see in Python. The equivalents are:

| Language | Google managed | Anthropic managed |
| --- | --- | --- |
| C# | `AnthropicVertexClient` | `AnthropicGoogleCloudClient` |
| Go | `vertex.WithGoogleAuth()` | `googlecloud.NewClient()` |
| Java | `VertexBackend` | `GoogleCloudBackend` |
| PHP | `Anthropic\Vertex\Client` | `Anthropic\GoogleCloud\Client` |
| Ruby | `Anthropic::VertexClient` | `Anthropic::GoogleCloudClient` |
| Rust | `vertex::Client` | `google_cloud::Client` |

When you migrate a service to the Google managed offering, the name in the middle column takes the place of the one on the right.